**Q: Total beginner here. What do I actually have to do to give Cowork its first job?**

Anthropic's on-demand webinar "Cowork Workshop: Foundations" lists four things for handing a first task to Cowork, the mode of Claude built for delegating multi-step work beyond chat:

1. Install the desktop app.
2. Point Claude at a working folder.
3. Connect your tools.
4. Delegate a piece of work end-to-end.

The first three items are setup, and the fourth is the handoff itself. The webinar is a hands-on introduction led by Anthropic's Cowork team, and over one hour it goes from setup to a finished deliverable, covering what Cowork is along with these first-task steps.